A small file may begin and finish downloading within one click. For the browser use tool on the Claude API (`browser_toolset_20260801`), skip `download_started` in that case and send just `download_completed`, since one `browser_state` block allows a given `download_id` only one entry. A slow download's start is not repeated on later results either. If the call fails, hold the event until the next success, because results with `is_error: true` must not carry it. All of these rules govern the event list named `state_changes`.